# How Claude Code combines list settings across files

Claude Code reads settings from several levels. From highest to lowest precedence, they are managed settings deployed by an organization, JSON passed with `--settings`, project local settings (`.claude/settings.local.json`), shared project settings (`.claude/settings.json`), and user settings (`~/.claude/settings.json`). For an ordinary single-value key, the highest level that sets it wins.

List keys behave differently. If `permissions.allow` appears in two or more files, Claude Code joins the lists together. Each file contributes its entries, and none of them erases what another file added.

Four keys that carry model lists or per-model entries are exceptions, and each has a rule of its own.

**`fallbackModel`** is an ordered chain in which the position of an entry matters. Claude Code therefore uses the complete value from the highest-precedence file that defines the key and does no merging.

**`modelPicker`**, which requires Claude Code v2.1.242 or later, consists of one ordered list of rows and a replace flag. Rows from two sources are never mixed. Only three sources count: managed settings, `--settings`, and user settings. The highest of those that defines the key supplies the entire value, and the key is ignored in project and local settings.

**`availableModels`** depends on whether the managed settings that apply define the list. When they do, entries added in user, project, or local settings are ignored. Some apps that embed Claude Code can supply their own model list instead.

**`modelSettings`** is resolved model by model, together with `effortLevel`, rather than being combined like `permissions.allow`.